**Checking a pull request against a team's own checklist**

Reviewing a pull request item by item against project rules can be packaged as a Claude Code skill with a bundled `checklist.md` placed next to SKILL.md. In the example given by the claude-code-setup plugin's skills reference, live pull request data arrives through two injected commands:

```yaml
- Diff: !`gh pr diff`
- Description: !`gh pr view`
```

Claude is then told to mark every checklist item ✅ or ❌ and explain the mark. The review happens in an isolated subagent because of `context: fork`, and only a user can launch it because of `disable-model-invocation: true`. This example skill, in anthropics/claude-plugins-official, is `pr-check`.